**Could a script use the Rate Limits API to bump our organization's limit before a traffic spike?** *I heard it can "set limits" and got hopeful.*

The setting part applies to workspaces. The Rate Limits API is Claude Platform's programmatic interface to rate limits, and it does two jobs: it reads the current rate limits of your organization and of your workspaces, and it sets rate limits for workspaces.

A workspace limit can't lift the organization's limits, so adjusting one won't add capacity overall. For more organization-level capacity, use **Request tier increase** on the Claude Console's Rate limits page, or contact Anthropic support if it's urgent. Also note that Claude Platform on AWS doesn't support per-workspace rate limit configuration.